Claude Desktop on 3P (third-party deployments) can copy earlier third-party sessions once, in the background, and bring more without asking. Scheduled tasks that were on run; one in Auto or bypass permissions mode gets Auto mode if its tab offers it (`autoModeEnabled`). Memory, instructions, and project descriptions apply immediately, unreviewed. Artifacts, folders Claude can change, program-running uploaded plugins (unless `userPluginUploadsEnabled` is off), and saved skills (unless `skillCreationEnabled` is off) arrive too, and most chats and tasks resume unconfirmed. The boolean `claudeAiImport.automatic3pImport` controls this regardless of `enabled`. Outside Admin Console organizations it is off when unset and needs `deploymentOrganizationUuid`, copying only sessions stored before that was set.